**Exercise: predict the behavior of a toolset configuration**

Read this entry from the `tools` array of an agent in Claude Managed Agents, then answer before checking.

```json
{
  "type": "agent_toolset_20260401",
  "default_config": {
    "enabled": true,
    "permission_policy": { "type": "auto" }
  },
  "configs": [
    { "name": "bash", "permission_policy": { "type": "always_ask" } },
    { "name": "web_fetch", "enabled": false },
    { "name": "web_search", "enabled": false }
  ]
}
```

1. Which policy governs `edit`?
2. What happens when the agent wants to run a shell command?
3. How many of the eight built-in tools are available?
4. Which names could a fourth override use?
5. Which overrides could take extra fields?

**Answers**

1. `auto`, meaning the server evaluates each call. No override names `edit`, so it follows `default_config`, whose two settings, `enabled` and `permission_policy`, apply across the whole toolset.
2. The call waits for approval. The `bash` item in `configs` replaces the default policy with `always_ask` for that tool alone.
3. Six. The default enables everything, and two overrides disable the web tools.
4. `read`, `write`, `edit`, `glob` or `grep`. Along with `bash`, `web_fetch` and `web_search`, these are the values that `name` accepts to identify a tool.
5. The two web items. The general form of an override is `{ "name": "...", "type": "...", "enabled": bool, "permission_policy": {...} }`, and `web_search` and `web_fetch` entries additionally accept web settings.